**Checking that a plugin's command runs in Claude Code**

To see `hello from my-plugin` in a Bash tool result after asking Claude to run a bare command, a Claude Code plugin needs three things: a script in its root `bin/` folder, the executable permission on that script, and the plugin loaded. The script has two lines, and one shell command sets the permission:

```bash
#!/bin/bash
echo "hello from my-plugin"
```

```bash
chmod +x bin/hello-plugin
```

Because the file is saved as `bin/hello-plugin`, the command Claude runs is `hello-plugin`.